**UI State and Components Specification (Claude Agent SDK email agent demo)**

The UI State and Components Specification is an undated design proposal for the email agent demo in the `anthropics/claude-agent-sdk-demos` repository. It describes persistent, structured UI state and React components that render that state in the chat interface. No item on its implementation checklist is checked, so it should be read as a plan and not as a record of finished work. The checklist has five phases: Core Infrastructure, Component System, WebSocket Integration, Frontend, and Examples. The last phase covers a financial dashboard, a package tracker, a task board, and documentation and tutorials.